How long does rebuilding a critical service from scratch take? What share of assets have a verified owner and a recent update? How much time is needed to answer the 10 questions a team would face in an incident's first hour? These three measures track, in turn, the resilience, estate map, and observability projects that Anthropic Cybersecurity Lead Michael Moore proposed in "Seven security projects for defenders to start now" on December 18, 2026.